# How to send Claude a message from an MCP App button (TypeScript)

These steps are for developers whose MCP App already renders in Claude. The code runs in the script of a view, which is one rendered instance of the app's UI.

**1. Add the HTML.** The view needs `<button id="plan">` and an element with `id="status"`.

**2. Connect, then send from the click handler.**

```ts
import { App } from "@modelcontextprotocol/ext-apps";

const app = new App({ name: "Shopping list", version: "1.0.0" });
await app.connect();

const button = document.querySelector("#plan");
const status = document.querySelector("#status");

button?.addEventListener("click", async () => {
  let message = "Continue in the conversation.";
  try {
    const { isError } = await app.sendMessage({
      role: "user",
      content: [
        { type: "text", text: "Plan three dinners from this shopping list: milk, eggs, rice, and spinach." }
      ]
    });
    if (isError) {
      message = "Claude didn't take the request.";
    }
  } catch {
    message = "The request couldn't be confirmed.";
  }
  if (status) {
    status.textContent = message;
  }
});
```

**3. Check the fields.** The `role` field is `"user"`, and `content` is a list of `text` blocks. Claude receives the call as a `ui/message` request. Stick to `text` blocks and make sure they aren't blank: Claude refuses a blank message, and it can refuse one that includes a block of any other kind.

**4. Keep the call tied to a user action.** A click or a key press in the view is the right trigger, because the user then expects what follows. Don't send when the view loads, and don't send on a timer.

**5. Test it.** Click the button in Claude. The status element shows one of three lines, depending on whether the call returned without an error, returned `isError`, or rejected.